**Q: Putting together an on-call runbook for our Claude API integration. Which reference links belong in it?**

Three operational references are worth adding. For HTTP error codes, what they mean and retry guidance, link `https://platform.claude.com/docs/en/api/errors.md`. For current rate limits, which are given by tier and by model, link `https://platform.claude.com/docs/en/api/rate-limits.md`, and note your own tier and models next to it so the on-call engineer reads the right figures. For API versions, link `https://platform.claude.com/docs/en/api/versioning.md`, which gives the migration guide URL for each Claude API version. The first two help during an incident, and the third is for the person who plans a move between API versions.